Two text blocks make up the fixed instructions in the Claude Messages API request fragment below, and both stay identical across calls. Together they form the stable prefix of the prompt. For prompt caching, the block that ends this prefix gets a third key next to `type` and `text`:

```json
"system": [
  {"type": "text", "text": "<house rules...>"},
  {"type": "text", "text": "<product catalog...>", "cache_control": {"type": "ephemeral"}}
]
```

That key, placed within the content block itself, is `cache_control`, and the marker it holds is `{"type": "ephemeral"}`.